**Structured outputs versus prompting techniques for JSON**

Structured outputs, set with `output_config.format` and a JSON schema, is the feature to use on current Claude models (Claude Opus 5.5, Claude Sonnet 5.5, Claude Fable 5.1 and Claude Haiku 5.5) when output must be guaranteed to match a schema. The Claude Cookbook recipe "Prompting Claude for JSON mode" (March 3, 2024) offers prompting alternatives. Its XML-tag and stop-sequence techniques work on every model, while prefill, which ends a request with a partial assistant message, is accepted only on the legacy Claude Haiku 4.5.